# Design note: moving from hand-run local sessions to a Claude Code project

**Current setup.** A developer starts several Claude Code sessions in the terminal. Each has a worktree, meaning its own working copy of the repository, and the developer follows them in agent view, the screen that tracks several local sessions side by side. With agent view the developer still launches every session and assigns its task.

**Proposal.** Adopt a Claude Code project (public beta on Pro, Max, Ultra, Team and Enterprise plans), a conversation in which Claude starts a thread for each task.

**Consequences**

- *The interface changes.* With a Claude account, projects open at claude.ai/code, in the desktop app or in the Claude mobile app. They are absent from the terminal CLI, the VS Code extension and the JetBrains plugin.
- *Existing sessions don't join automatically.* A session started by hand in a terminal or IDE remains outside all projects. Its work can be brought into one, as can the work of a cloud session the developer started.
- *Bringing work in is a menu action.* **Move to project** is the choice for a chat or cloud session, and **Continue in project** is the choice where a session's menu shows that instead.
- *Cloud threads drop the worktree step.* Every cloud thread clones its repositories into a cloud sandbox of its own and works on its own branch, so it needs no worktree.
- *Placement of a thread is fixed.* A thread belongs to one project and can't be moved or copied to another, or moved out to stand alone.

**Recommendation.** Decide the project's scope before sending tasks, since threads stay in the project where they start.